**`file_policy` (browser toolset, Anthropic Python SDK)**

`file_policy` is the option of `browser_toolset_20260801` that the SDK runs on `file_upload` calls before they reach your browser driver. It takes a `BetaFilePolicy`, for example `BetaLocalFilePolicy`. If you leave it unset, uploads are refused and download paths stay hidden. The `file_upload` tool lets the page the model is browsing read files from the browser host, so choose one of two setups: supply a `file_policy`, or keep `file_upload` off. The toolset is used through `client.beta.messages`.

```py
browser = MyBrowser(  # your driver subclass
    backend,
    file_policy=my_file_policy,  # a BetaFilePolicy
    configs={"file_upload": {"enabled": True}},
    confirm=confirm,  # file_upload cannot be enabled without it
)
```